**Deliverables brief: what the MCP File Uploads Working Group intends to produce**

The File Uploads Working Group of the Model Context Protocol (MCP) has planned output in three categories, and everything listed here is planned work rather than a shipped feature.

| Category | Planned output |
| - | - |
| Specification | A minimal, schema-level mechanism for declaring file inputs and the wire format for delivering them, anchored on SEP-2356, "Declarative file inputs" |
| Reference implementations | SDK types and helpers for `FileInputDescriptor`, data URI encoding, and a sample host flow that demonstrates picker invocation and value substitution |
| Documentation | Specification sections on file input declaration, and a migration guide for servers that currently use ad-hoc base64 instructions |

SEP-2356 is a proposed change to the MCP specification. In the group's charter, last changed on 2026-10-21, its status is Draft, meaning that it has not been accepted into the specification. The reference implementations are tied to that draft.

Four criteria define success for the group. The first is acceptance of a SEP that defines both the file input descriptor and the wire encoding. The second is reference implementations in at least two Tier-1 SDKs, of which the TypeScript SDK is the first planned. The third moves from samples to real use: at least one production host has to render a native file picker from the descriptor. The fourth is conformance test coverage for the new schema keyword.

A single TypeScript implementation would not meet the SDK criterion, since a second Tier-1 SDK is needed. Likewise, the sample host flow is a demonstration, whereas the host criterion calls for a production host.